Pricing, a page in the Claude Platform docs, expresses Claude API prices per million tokens. It gives figures for input tokens and for output tokens, and the figures shown there are the current ones. A developer or an agent can retrieve it as Markdown from `https://platform.claude.com/docs/en/about-claude/pricing.md` whenever up-to-date rates are needed for a cost calculation.